**Q: I maintain our review tooling and want a reference point. How is the sample `code-reviewer` agent scoped, and what is it told to report?**

The `code-reviewer` agent is part of `code-quality`, the sample Claude Code plugin in the `plugin-structure` skill of `plugin-dev` (repository `anthropics/claude-plugins-official`). Its file lists five areas of expertise: bug detection, security analysis, performance, standards compliance and test coverage. The review has five steps: an initial scan for obvious issues, deep line-by-line analysis of changed code, context evaluation of the impact on related code, comparison with project and language best practices, and prioritized recommendations. For each file, the output format calls for an overall assessment, critical issues (must fix before merge), important issues (should fix), suggestions (nice to have) and positive feedback on what was done well.